**Create Enrollment URL against `api.anthropic.com`**

Create Enrollment URL, from the beta User Profiles API, has this request form when addressed to `api.anthropic.com`. It is a POST with no body, signaled by `Content-Length: 0`, and the API key is sent as a Bearer token:

```bash
curl https://api.anthropic.com/v1/user_profiles/$USER_PROFILE_ID/enrollment_url \
    -X POST \
    -H 'Content-Length: 0' \
    -H 'anthropic-version: 2026-10-21' \
    -H "Authorization: Bearer $ANTHROPIC_API_KEY"
```

One caution applies: enrollment URLs send an end customer to the Verification Portal from Claude Platform on AWS, and on the Claude API the thing to create is an action URL.